A retailer reaches Claude through more than one cloud, and the operations lead, Ingrid, wants traffic broken down by the platform that served it. Her team currently keeps a hand-edited table of hostnames for this purpose.

Every OpenTelemetry span from the Claude API and the Anthropic SDK has the string attribute `gen_ai.provider.name`, which names the platform that serves the request:

| Value | Platform |
| --- | --- |
| `aws.bedrock` | Amazon Bedrock, including `bedrock-mantle` |
| `gcp.vertex_ai` | Claude Models on Google Cloud (Google managed) |
| `anthropic` | Everywhere else |

Ingrid groups her spans by this attribute instead of by hostname. The value `anthropic` covers more than the Claude API alone. Claude Platform on AWS, Microsoft Foundry, and Claude Models on Google Cloud (Anthropic managed) all fall under "everywhere else", so this attribute does not separate those platforms from one another.